**Q: I'm new to running a community, and I worry my Discord polls nudge people toward the answer I want. Can a Claude plugin help me word them fairly?**

Discord Messages Skills by Automations.app, a plugin in the Claude marketplace, includes a skill aimed at this: `discord-feedback-poll-design`. It designs neutral feedback prompts and poll questions for Discord communities, along with follow-ups that are interpretable. The skill's description names three things it stays away from: coercion, identity collection and fake engagement. It designs the wording only. The plugin has no account connection and does no sending, so it won't publish the poll to your server.